**Timeline of a Zoom RTMS connection, from webhook to heartbeat**

Zoom RTMS streams session media to your server over a signaling WebSocket, which handles control, and a media WebSocket, which handles data. Each message carries a numeric `msg_type`. The sequence below follows the RTMS connection architecture reference in the partner-built Zoom plugin in anthropics/knowledge-work-plugins.

1. **The webhook arrives.** Its payload contains `server_urls`, which supplies the address of the signaling WebSocket.
2. **The signaling handshake begins.** The client sends a Handshake Request (`msg_type` 1) to the Signaling Server.
3. **The Signaling Server answers.** Its Handshake Response (`msg_type` 2) contains `media_server.server_urls`. The client takes the media WebSocket URL from `media_server.server_urls.all`.
4. **The media handshake begins.** On the media socket, the client sends a Media Handshake Request (`msg_type` 3) that includes `media_params`.
5. **The Media Server answers.** It replies with a Media Handshake Response (`msg_type` 4).
6. **The client declares itself ready.** It sends Client Ready (`msg_type` 7) on the signaling socket. This message goes out only after the media handshake is complete.
7. **Heartbeats keep both sockets open.** On the signaling connection and on the media connection alike, the server sends a Keep Alive Request (`msg_type` 12) and the client replies with a Keep Alive Response (`msg_type` 13).

The order follows from where each URL comes from. The webhook gives the signaling address, and the signaling handshake gives the media address, so step 4 depends on step 3. Step 6 then returns to the signaling socket, even though the event that triggers it happens on the media connection.